**Local session data in Claude Code and Cowork**

Claude Code (local mode), used in the terminal or the Code tab of Claude Desktop, and Cowork (local mode), used in Claude Desktop, both store session data on members' computers. Under the unified HIPAA configuration on Enterprise plans, the organization is responsible for securing that data and for deleting it. A Business Associate Agreement with Anthropic that covers these features doesn't change who handles the local copies.